**`--protocol-era <era>` in the MCP Inspector**

`--protocol-era <era>` sets the protocol era that the Model Context Protocol (MCP) Inspector negotiates. It takes `legacy`, `auto`, or `modern`. On the web client it requires an ad-hoc target, a single server named directly as a command or URL. The CLI and TUI additionally let the flag override the `protocolEra` setting of a file.

```bash
mcp-inspector node build/index.js --protocol-era legacy
```